Deciding what to refactor first in an old codebase can be based on two things, according to Anthropic: code complexity metrics and business impact. Alongside that prioritization, teams produce dependency graphs of the system and find its dead, unused code. Anthropic says teams do all three with Claude Code and calls this modernization use "legacy system analysis."